Monday morning, the team behind a restaurant menu platform finds that Friday's job never finished. Their Claude Managed Agents (beta) agent was updating menus in a dynamic workflow run, and a tool set to `always_ask` had paused for confirmation with nobody answering.

A call that pauses for confirmation (`always_ask`, or `auto` with no determination) waits indefinitely until the client answers it. The event loop needs a branch that answers each `agent.tool_use`, `agent.mcp_tool_use` or `agent.custom_tool_use` whose `evaluated_permission` is `ask`. When a person is present, the branch can pass along their decision. When the job is unattended, as on weekends, it denies the call.

One teammate suggests approving everything so that jobs never stall. The branch must never do that, because allowing every call would turn `always_ask` into always allow.